**I thought every command I send while Claude is working in Claude Code waits in the queue. Why did `/model` react instantly?**

Most commands are queued, but Claude Code runs some the moment you send them. That group includes three that change a setting: `/model` for the model, `/effort` for the effort level, and `/fast` for fast mode.

Running immediately doesn't mean the current turn always picks up the change. `/model` takes effect from the next request in the running turn, after any cache warning is confirmed. `/effort` applies to the next message you send. `/fast` changes the speed by your next turn, with some cases where it changes sooner.